**GCP, Kubernetes, self-hosted Managed Agents. Which role for the files bucket?**

Storage Object User. Give that role on the bucket to the workload identity of your self-hosted Claude Managed Agents server. The bucket then serves as the file store, which holds file contents and turns on the Files API (in preview on self-hosted servers).

In the server values file, the Google Cloud Storage setting needs the `gcs` backend and the bucket name:

```yaml
server:
  config:
    files:
      store: {backend: gcs, gcs: {bucket: <bucket>}}
```

Use a private bucket that holds nothing else and has no rules that delete, archive, or lock objects. The server also needs 1 GiB more memory.